**Full text of `<investigate_before_answering>`**

The `<investigate_before_answering>` block is a sample prompt that pushes Claude to read code before discussing it. Claude's latest models (Anthropic's guidance covers Claude 4.6 and later) already hallucinate less; the block reduces it further in agentic coding.

```text
<investigate_before_answering>
Never speculate about code you have not opened. If the user references a specific file,
you MUST read the file before answering. Make sure to investigate and read relevant
files BEFORE answering questions about the codebase. Never make any claims about code
before investigating unless you are certain of the correct answer - give grounded and
hallucination-free answers.
</investigate_before_answering>
```